A team unable to use Anthropic's managed products can still follow the security practices of an AI-native software development lifecycle by running two tools on its own: the `/security-review` command and the open-source security review GitHub Action. Existing scanners stay in use, because Claude Code's security tools are meant to run in addition to them. Both points appear in the description of the security lead's role in Anthropic's article "The path to an AI-native SDLC."